The Mailopoly plugin for Claude, listed in the Claude marketplace on claude.com, includes two components. One is a connection named Mailopoly, which connects to `fastapi.prod.aws.mailopoly.com`. The other is named `connect-mailopoly`, and its description says that it signs the user in to Mailopoly so that the email tools work.